# Incident review: MCP connector errors during a Claude Sonnet 5.6 trial

**Summary.** An inventory assistant that reaches its tools through the MCP connector on the Claude API was switched from Claude Sonnet 5.5 to Claude Sonnet 5.6 in staging. Three separate causes produced 400 errors.

**Cause one: the server name.** The staging server was named `localhost:8080`. Claude Sonnet 5.5 accepts that name, and Claude Sonnet 5.6 rejects it because of the colon. The team renamed the server `inventory_staging`. A short name built from ASCII letters, digits, hyphens, and underscores needs no change. Any name outside that pattern should be tested, then renamed if the API refuses it.

**Cause two: a changing tool list.** Later, open conversations began to fail with a "bound to a different conversation" 400 error. When a client sends a thinking block back, the API verifies that the system prompt, the tools, and the messages ahead of that block are unchanged. On Claude Sonnet 5.6, a Messages API request that fails the check gets this error by default, although the same request might go through on Claude Sonnet 5.5. The MCP server had gained a tool while those conversations were running, and a change in an MCP server's tool list can fail the check.

**Cause three: a history filter.** A cleanup function removed thinking blocks that had no text before it resent the history. Omitting an empty thinking block can fail the same check.

**Actions.**

- Keep empty thinking blocks in the history that is sent back.
- Search for any code that edits earlier turns before production is switched.
- Apply every migration fix that changes the tools in new conversations.